A startup sells an employee-training platform and plans a connector that imports customers' progress in Anthropic's Claude courses. The product manager drafts a settings page offering the connector to every customer, and an engineer asks which accounts it can actually serve.

The connector would call the Admin API's Claude Academy enrollments endpoint, which lists enrollments: one member's record in one course on Claude Academy, Anthropic's course site. Two conditions decide who can use it. First, the customer has to be a Claude Enterprise organization, because the endpoint is offered to no other kind. Second, a Claude Enterprise organization that has HIPAA readiness enabled can't use it either.

The setup screen should therefore state both conditions before asking for credentials. An eligible customer also needs an Enterprise Admin API key with the `read:academy` scope, created in claude.ai by its primary owner.